`/voice`, `/mobile`, `/chrome` and `/upgrade` are examples of Claude Code slash commands whose availability depends on the current authentication setup. Claude Code 2.1.84, released on March 26, 2026, changed how such commands were presented. When a command was unavailable for the auth setup in use, it was hidden instead of being shown.